A teammate cannot open a prototype that someone else made with Claude until its creator shares it. This holds for every design made in Claude Design, the feature that turns a described idea into clickable screens. Before and after sharing, the creator finds the design in the place where Claude keeps it, which is Artifacts in the sidebar.